A backend engineer at a logistics company needs to add a field to the `Shipment` type in his monorepo's shared package. The API and the web front end both use that type in dozens of places, and he wants every usage to end up matching.

Updating a shared type along with every call site is a typical cross-package change, and Claude Code has two techniques for keeping it consistent.

1. **Give Claude the whole change in one session.** He describes the type edit and all its call sites together, so Claude doesn't re-derive its decisions package by package.
2. **Plan before editing.** He starts in plan mode, where Claude writes the plan to a file. A long session compacts its context as it goes, and Claude Code re-injects that file after each compaction.